Claude Science, Anthropic's agentic research app, lets scientists iterate on outputs in plain language. They can click directly on a figure to drop an annotation, or ask for a change such as making an axis log scale or running again without the outliers. The agent reads the exact code that produced the artifact and edits it surgically rather than regenerating something that looks roughly right. Every version is saved with its provenance intact, and a session can be forked from any point to explore two approaches in parallel without losing the original thread.